**Labeling a project's conversation total correctly**

A dashboard that prints "chats" beside every claude.ai project's total will mislabel some rows. Projects in the new projects experience contain remote sessions in place of chats, and the Claude Enterprise Compliance API reports how many there are, up to 5,000, under a field whose name suggests otherwise: `chats_count`. Check `is_coordinated` before choosing the label, because `true` identifies a new-experience project whose figure is a session count.